**Notifications in the Model Context Protocol**

A notification is one of the JSON-RPC 2.0 message types defined by the Model Context Protocol (MCP) specification, version 2026-07-28. It is a one-way message, and either party can send it: a client can notify a server, and a server can notify a client. Whichever side receives a notification MUST NOT send a response. This sets notifications apart from MCP requests, which travel from client to server to start an operation and are answered with either a result or an error.